Language teachers generate lesson slides in a Go web app and then ask for revisions. The developer knows how to load the presentation ability on the first call, but is unsure where the earlier container's id belongs on the second call, or whether the skill list can be dropped.

One variant covers both calls in the Anthropic Go SDK. `OfContainers`, part of the non-beta `Container` union on `client.Messages.New`, loads Agent Skills through `&anthropic.ContainerParams{Skills: skills}`. On a later request on the same container, it carries that container's `ID` next to the same `Skills` list, so the list stays. A code execution tool must also be in `Tools`, because skills need one.

```go
skills := []anthropic.SkillParams{
    {Type: anthropic.SkillParamsTypeAnthropic, SkillID: "pptx", Version: anthropic.String("latest")},
}
container := anthropic.MessageCreateParamsContainerUnion{
    OfContainers: &anthropic.ContainerParams{Skills: skills},
}

// Later request: same Skills, plus the ID
if response.Container.ID != "" {
    container.OfContainers.ID = anthropic.String(response.Container.ID)
}
```